Working down a cost-cutting checklist, the developer of a sports-recap writer applies every item at once. The house style guide, which nearly every recap uses in full, goes behind a lookup tool. Four small tools become load-on-demand. A short score table is sent to a sandbox with nothing to calculate.

These are progressive-disclosure techniques for Claude API input tokens (send what the task needs, let the model fetch the rest), and each has a skip-when condition. Skip moving a document behind a tool when most calls consult most of it, since a document in the cached prefix is cheap, or when an eval shows misses on rules the model now has to look up. Tool search with `defer_loading` is overhead below roughly 10K tokens of schemas. The Files API plus code execution only adds tokens when there is nothing to extract or compute.